**The "Blocked by your organization’s policy" card**

**Blocked by your organization’s policy** is the card that the Claude and Code tabs of Claude Desktop on 3P display when an LLM gateway refuses a message with the `dlp_request_denied` error code. The card shows the text from the gateway's `error.message` as plain text. It cuts off long messages, so keep that text under 1,000 characters.